**Google Drive, Gmail, Microsoft 365 and other connectors as file destinations**

Uploading a file from Claude Code to Google Drive, Gmail or Microsoft 365 goes through each connector's own file tools. For other destinations, check where the connector came from. It has to have been added in claude.ai from the Anthropic Directory, and it has to support receiving files, in order to use Claude Code's beta file transfers feature.